A solo engineer at a young company has been switching coding assistants every week and wants to know what someone who has already run that comparison settled on. One answer comes from Jack Stettner, CTO and sole engineer at Ambral, in Anthropic's November 17, 2025 article "How three YC startups built their companies with Claude Code." He works in three phases: research and planning with Opus 4.1, then implementation with Sonnet 4.5. That approach prevailed over the other workflows he tried, and it was influenced by some of Dexter Horthy's work at HumanLayer. Stettner gave his reason for the choice of models as a personal opinion at that date: "I tried every coding tool, and I experimented with basically every model. I just think Anthropic's models are the best at tool use right now, and that translates to code."